A sandbox in the claude-quickstarts OpenShell demo for Claude Managed Agents has narrow network and file permissions. It can reach six routes on `api.anthropic.com` and no other host. Four of those routes concern the sandbox's own session, and two concern work items in its own environment, a work item being the queue entry a session gets when it has something to run. For files, writing is possible only under `/workspace` and `/tmp`.